**Q: How can I tell whether the current user has actually entered their Zoom breakout room or has only been assigned to it?**

In the Zoom Web SDK, call `ZoomMtg.BreakoutRoom.getCurrentBreakoutRoom` and read `attendeeStatus`, which arrives in `response.result` together with `roomId` and `name`. The Breakout Rooms reference in the Zoom plugin for Claude lists three values. Status 1, UNASSIGNED, means the user is not assigned to any room. Status 2, ASSIGNED_NOT_JOIN, means the user is assigned but hasn't joined yet. Status 3, IN_BO, means the user is currently in a breakout room.

```javascript
ZoomMtg.BreakoutRoom.getCurrentBreakoutRoom({
  success: (response) => {
    const { roomId, name, attendeeStatus } = response.result;
    console.log(`Current room: ${name}, Status: ${attendeeStatus}`);
  }
});
```